**Q: FileChanged hook returns `systemMessage`. It shows up in my terminal, but my SDK client never gets it. Bug?**

That is expected behavior in Claude Code. When a FileChanged hook, the hook that runs after a watched file changes on disk, includes `systemMessage` in its JSON output, Claude Code displays the text as a brief terminal notification in interactive sessions. That message does not reach the SDK message stream, so a client reading the stream won't find it there. Write it as a short notice for the person at the terminal, such as a note that `.env` changed, and don't make SDK client logic depend on receiving it.